**A coworker bounced my note on our Claude app's eval inputs. It said the set "looks reasonable." Too picky?**

Your coworker has a point. Observations about an eval's input set should be quantitative: counts, named cases or measured scores. "Looks reasonable" is an impression and gives the reader nothing to check against the cases. A rewrite could read: "Of 40 inputs, 28 are order-status questions and 2 are cancellations. Cases `c07` and `c31` are near-duplicates." The app's owner can verify that statement and act on it. The note accompanies the inputs and doesn't replace them, so the owner still reads the actual cases before approving the set.